`Effort`, set under `OutputConfig` in the Anthropic Go SDK, is the Claude API parameter for cost-quality control, and its default differs between models. Claude Opus 5.6, Claude Sonnet 5.6 and Claude Opus 5.5 default to `medium`. Claude Opus 5 defaults to `high`. On the three `medium` models thinking is always on, and `Effort` is how a developer controls its depth.